Version pins in client code are untouched by `agents.update()` in Claude Managed Agents (beta). A pin means the code names one particular version of an agent when it creates sessions. The update creates a new version under the same agent ID, but code that names the earlier version goes on creating sessions with that earlier version. Rolling out the change therefore takes a second edit: the pinned version in the code has to be moved to the new one.